# Decision Guide: Which Connectors to Add to the Engineering Plugin

Anthropic's engineering plugin in anthropics/knowledge-work-plugins needs no integrations. Each of its commands and skills runs standalone on what you provide: pasted code, a description of your system or uploaded files. MCP connectors, which link the plugin to your team's tools, make it what its documentation calls "supercharged." Choose connectors by the workflows you use.

**If you write standups,** connect source control, a project tracker and chat. GitHub and GitLab are example source control tools; Linear, Jira and Asana are example trackers; Slack and Teams are example chat tools.

**If you review code,** source control is the relevant connector, because it lets the plugin pull PRs automatically.

**If you debug,** add monitoring, such as Datadog or New Relic, so that logs and metrics can be pulled in.

**If you handle incidents,** combine monitoring, chat and incident management. PagerDuty and Opsgenie are the incident management examples.

**If you prepare deploys,** the deploy checklists are enhanced by CI/CD and source control.

**If you make architecture decisions,** connect a knowledge base such as Notion or Confluence. The `/architecture` command creates or evaluates architecture decisions and produces a structured ADR (architecture decision record) with options analysis, trade-offs and a recommendation. A knowledge base lets it find prior ADRs; without one, you describe the system yourself.

The tools named here are examples only. To confirm whether a particular tool is supported, check the full list in the plugin's CONNECTORS.md file.